Three exceptions separate Claude Haiku 5.5, and the other Claude 5.5 and earlier models including Claude Mythos Preview, from the general schema rules. A `"$ref": "#"` pointing at the root schema from outside `$defs` and `definitions` passes the API, yet no nested value can be written there, leaving an empty or invalid one silently. Letter case in `enum` and `const` output isn't fixed. Nonstandard keywords mostly go through, although later models respond with an error. Apart from these, the ordinary JSON Schema limitations for structured outputs apply.